**Every limit I get back for my workspace says `"source": {"type": "workspace"}`. Is the field broken, or am I missing something?**

That is the expected output. The `source` field says where a limit's `value` comes from, and by default the Rate Limits API endpoint `/v1/organizations/workspaces/{workspace_id}/rate_limits` returns only overrides stored on the workspace. Each limiter in that response has four fields, `type`, `value`, `org_limit` and `source`, and `source` is always `{"type": "workspace"}`:

```json
{
  "type": "requests_per_minute",
  "value": 1000,
  "org_limit": 4000,
  "source": { "type": "workspace" }
}
```

The other value, `{"type": "organization"}`, marks a limit inherited from the organization. It appears only when the request passes `include_inherited=true`.